# Choosing an Input Format for MultiVI

MultiVI is a deep generative model for multiome data, in which RNA-seq and ATAC-seq come simultaneously from the same cells. The scvi-tools skill in Anthropic's bio-research plugin (knowledge-work-plugins repository) has a MultiVI reference on analyzing the two jointly, and it accepts data in either of two starting forms. Both rely on four Python packages:

```python
import scvi
import scanpy as sc
import mudata as md
import numpy as np
```

**If the data is in one `.h5mu` file, use MuData.** This is the recommended format. A MuData object keeps one AnnData object per modality, with RNA counts in `mdata.mod['rna']` and ATAC counts in `mdata.mod['atac']`.

```python
mdata = md.read("multiome.h5mu")
```

**If RNA and ATAC are in separate `.h5ad` files, load two AnnData objects.** This route carries a condition: both objects must contain the same cells in the same order. Intersecting the cell names and subsetting both objects meets it.

```python
adata_rna = sc.read_h5ad("rna.h5ad")
adata_atac = sc.read_h5ad("atac.h5ad")

common_cells = adata_rna.obs_names.intersection(adata_atac.obs_names)
adata_rna = adata_rna[common_cells].copy()
adata_atac = adata_atac[common_cells].copy()
```

**After preprocessing, build a combined MuData.** The RNA and ATAC data are prepared as separate AnnData objects. Once that is finished, the workflow intersects the cell names again to ensure matching cells and assembles the object that MultiVI is set up on:

```python
common_cells = adata_rna.obs_names.intersection(adata_atac.obs_names)
adata_rna = adata_rna[common_cells].copy()
adata_atac = adata_atac[common_cells].copy()

mdata = md.MuData({
    "rna": adata_rna,
    "atac": adata_atac
})
```